`sshTransport` set to `builtin` keeps Claude Desktop on its built-in SSH library in third-party (3P) deployments. It became relevant with a breaking change in v4.16336.0 (2026-11-03), which made SSH on Windows reach hosts new to the device through Microsoft OpenSSH 9.4 or newer. On PCs that keep no app data, this applies to every host. To stay on the library, set the value everywhere settings are managed. Mac and Linux then use the library too.